**How do I tell which person a row belongs to in the Claude Enterprise per-user token report? I can't find a `user_id` at the row level.**

Look inside `actor`. In the legacy Get Per-User Token Usage response (`GET /v1/organizations/analytics/user_usage_report`), every row in `data` names the user its usage is attributed to in an `actor` object, whose `type` is always `"user_actor"`. The example response shows this shape:

```json
"actor": {
  "deleted": true,
  "email_address": "jane@example.com",
  "name": "Jane Smith",
  "type": "user_actor",
  "user_id": "user_01AbCdEfGhIjKlMnOpQrSt"
}
```

So the ID is at `actor.user_id`, next to `name`, `email_address` and a boolean `deleted`. The same actor can appear on several rows when `group_by[]` or `bucket_width` splits that user's usage.